**We're rolling Claude Code out to about forty engineers. How do we keep security consistent, and can we tell if someone changes settings mid-session?**

Claude Code gives teams several tools for this. Use managed settings to enforce your organizational standards, and share approved permission configurations through version control so everyone works from the same reviewed setup. Train team members on security best practices as part of the rollout.

For visibility, monitor Claude Code usage through OpenTelemetry metrics. Your mid-session question is what `ConfigChange` hooks address: they let you audit settings changes made during sessions, or block those changes.